**Deciding by how long your async calls take**

Count how many of a conversation's async tool calls would report back only after the server-side copy of the conversation has lapsed, which happens 5 minutes after its last request. An occasional straggler can be handled by replaying from your own history. When the majority are that slow, nearly every result costs a failed request plus a replay, and the better choice on the Claude Messages API is to go without a message thread (beta) by omitting `thread`.